Dana consults for two clients who both want an internal tool available in Claude Desktop. Each registered a single-tenant app in Microsoft Entra. One client has an ordinary tenant, and the other's tenant is GCC High. She wonders whether one configuration can be copied to the other.

It can't. Both entries are managed MCP servers with **OAuth** set to **Bring your own client**, but they identify the tenant differently.

For the ordinary single-tenant Entra app, Dana enters the Directory (tenant) ID in **Tenant ID**. That field requires **Scope**, so she fills it in as well.

For a GCC High or DoD tenant, she leaves **Tenant ID** empty and enters the tenant's issuer in **Authorization server**, replacing the placeholder with the real ID:

```json
["https://login.microsoftonline.us/<tenant-id>/v2.0"]
```